Access Transparency enrollment affects what an organization can find in the Activity Feed of Anthropic's Compliance API. For enrolled organizations, Access Transparency events are recorded even while the Compliance API is off, so the feed can include some that are dated before the API was first enabled. This does not extend to other activity from that earlier period, which is not backfilled.